**We call Claude through Bedrock and Foundry. Are stream refusals only a direct-API thing?**

Our team runs on several clouds, and I'd like to know where a safety classifier can cut a streamed response short.

**Answer:** Plan for it on every platform. Streaming refusals, where a safety classifier stops a response while it streams, are stable on:

- Claude API
- Amazon Bedrock
- Amazon Bedrock (bedrock-runtime)
- Claude Platform on AWS
- Claude Models on Google Cloud (Anthropic managed)
- Claude Models on Google Cloud (Google managed)
- Microsoft Foundry

With the Messages API, they are available for all models on each of these, are always on, and end the stream with `stop_reason` `"refusal"`. For Managed Agents, streaming refusals are in beta, on the Claude API and Claude Platform on AWS.